The Artifacts view, added in Claude Desktop v1.13576.0 on 2026-06-16, listed chat, Code, and Cowork artifacts in one searchable place. It came with a "New artifact" menu and a "Filter by" control for narrowing the list by source. The release also updated the in-session artifact panel in Code. Users could switch between a session's published artifacts from the title dropdown, see when an artifact was last updated, copy a share link, and open, share, or delete the artifact from the overflow menu.